**Memory tool and prompt caching**

The memory tool on the Claude API is a standard client tool. Prompt caching, which reuses a request prefix marked with `cache_control` breakpoints, has no special interaction with it. That puts memory in the same category as the text editor and bash tools. General invalidation rules still hold for a request that uses memory; changing `tool_choice`, for instance, invalidates the messages cache.